A home renovation estimator gives Claude a price lookup function that runs on the company's own servers. In one response, the model requests a lookup and also asks a stronger model for guidance, yet no guidance appears. The developer wonders which of the two to answer.

With the advisor tool, in beta on the Claude Messages API (header `advisor-tool-2026-03-01`), an executor model consults an advisor model server-side. When the executor calls a client tool, meaning one the application runs, in the same turn, the response ends with `stop_reason: "tool_use"` and the advisor call remains pending.

The application handles only its own part: run the price lookup and send the `tool_result` blocks in the usual way. The pending advisor call executes at the start of that next request. Because a call is pending, the advisor tool must remain in `tools` on that request.